Paying $0.20 for a million input tokens in place of the $4 base price is what a cache read offers on Claude Opus 5.5, a rate of 5% that does not hold for every Claude model. Writing to the cache costs $8 per million tokens for the 1-hour option or $5 for the 5-minute option, and prompts under 512 tokens are too short to cache. These are the model's prompt caching terms.